**Beta token** is one of the labels that marks an MCP tunnel in claude.ai as a research preview tunnel. A **Beta** badge on the tunnel's page means the same, and so does a page that has no **Connect tokens** section. Any one of these is enough. A Claude Enterprise organization that has such a tunnel reads "Upgrading from research preview" before it begins the Docker Compose setup.